**Filtering Claude spend to a pilot group**

Twelve editors at a film studio are trialing Claude, and a stored list of their IDs drives a small cost report. The developer porting it can't find a user filter among the newer parameters and assumes the IDs must be looked up again.

They don't. The legacy Claude Enterprise usage and cost reports filter people with `user_ids[]`. The beta Usage and Cost Analytics API renames that filter `actor_ids[]`, where an actor is the identity that made a request. It takes the same tagged `user_...` IDs, so the stored list works unchanged:

```
Before: user_ids[]=user_...
After:  actor_ids[]=user_...
```

The filter list accepts up to 100 values. Adding `group_by[]=actor` on `/analytics/cost` or `/analytics/usage` gives each editor a separate row. Requests use the organization's existing `read:analytics` key and need the `anthropic-beta: analytics-usage-cost-2026-08-24` header.